**Plaid in Claude is part of Personal Finance**

*Q: I've set up Slack and Google Drive connectors in Claude already. I assume Plaid is just one more of those, with identical rules?*

Don't assume that. Plaid belongs to Personal Finance in Claude, and it comes with requirements and limits of its own.

Connectors in general let Claude access your apps and services, retrieve data and act in them, and web connectors are available to all users on Claude, Cowork, Claude Desktop and Claude Mobile. For Plaid, the Personal Finance requirements and limits are the ones to check. Read the Claude Help Center guide on using Personal Finance in Claude before you plan around it.